Five skills, 13 storefront tools and 7 presentation tools define the shopping agent of Anthropic's commerce-agents repository when it is hosted on Managed Agents, together with a model, an effort setting and a system prompt. The prompt, `system.md`, is derived from `shopping_agent.prompt.build_static_system`, and a reader can find the differences listed in its header. The skills, tools, model and effort are declared in the manifest, `shopping-agent/agent.yaml`, under the `shopping-agent/managed-agents` directory.